"Building with the Claude API" is a course on Claude Academy. It spans the full spectrum of working with Anthropic models through the Claude API, taking in prompting, tool use, retrieval-augmented generation (RAG), agents, the Model Context Protocol (MCP) and production patterns. Its coverage runs from basic usage up to advanced agent architectures. Claude Academy has marked the course as retiring soon.